**`_turns_since_reminder` counts user turns**

`_turns_since_reminder` times the one-line refresher that reminds the model its fan-out mode is still active in Anthropic's Python orchestration mode example for the Claude API (`claude-opus-5-6`). The increment sits above the inner tool loop, so it executes once per call to `ModeAgent.turn`:

```python
self._turns_since_reminder += 1

for _ in range(MAX_MAIN_TURNS):
```

API requests made inside that `for` loop leave the value alone. Sending `MODE_ENTER` (the full mode text) or `MODE_REFRESH` (the refresher) sets it back to 0, and it is compared against `TURNS_BETWEEN_REFRESHERS`. Both notices are mid-conversation system messages, which work only where the model and platform support them.